**Am I right that Claude Cowork shows up in Anthropic's CISO webinar only as an example, not as the whole subject?**

That's correct. In "Secure the Advantage: A CISO's Guide to Agentic AI", Anthropic's Deputy CISO Jason Clinton uses Claude Cowork as one example of how governance primitives, the basic controls for governing an agent, can ship alongside the capabilities themselves. Four primitives are named for that example: scoped access, network egress controls (limits on outbound network traffic), SIEM-routed telemetry (activity data sent to a security information and event management system), and admin-paced rollout. Anthropic states that the session goes beyond any single product and serves as a working framework for agent governance.